A fitness-coaching app is midway through an upgrade: half its workout-plan traffic runs on Claude Sonnet 5.5 and half on Claude Sonnet 5.6. Both halves ask Claude Sonnet 5.5 for direction on complicated plans, and the upgraded half now returns a `400 invalid_request_error`.

The app relies on the advisor tool (type `advisor_20260301`, Messages API beta), in which an executor model consults an advisor model. A Claude Sonnet 5.6 executor accepts ten advisors. Nine match what Claude Opus 5.6 accepts: Mythos and Fable 5.2, 5.1 and 5, plus Opus 5.6, 5.5 and 5. The tenth is `claude-sonnet-5-6`. A Claude Sonnet 5.5 executor accepts the same ten and adds `claude-sonnet-5-5`, for eleven.

So `claude-sonnet-5-5` is valid only for the older half. Setting the tool definition's `model` to any of the shared ten, for example `claude-sonnet-5-6`, serves both halves.